Each problem in a competition set needs a thinking budget of its own and a verifier that starts from a fresh context, so a single agent should never attempt the whole set. The alternative is a separate solver workflow for every problem, all run in parallel from one verbatim prompt, followed by per-problem adversarial verification. The results go into a single PDF, which shows proofs where verification passed and "No confident solution" plus partial notes where a problem abstained. Anthropic's math-olympiad skill (repository anthropics/claude-plugins-official) prescribes this procedure.